**From side-by-side comparison to the workshop board**

Before each competitive workshop, design lead Odile spends an afternoon dragging rival screenshots next to her team's latest Figma frames, then retypes her scores onto a Miro board for the group to discuss.

Claude Cowork can take on both ends of that routine through connectors, which link Claude to outside tools. For a competitive heuristic audit, meaning a scoring of competitor screens against usability principles, Odile adds two of them:

- **Figma** lets Claude compare competitor screens against her team's own current frames side by side.
- **Miro** lets Claude drop the scored teardown onto a board for the competitive workshop.

Each tool needs its own connector, so she connects Figma and Miro separately, and she controls the permissions and access involved.